# How to run the Claude Tag gateway sample locally

These steps start the gateway from `anthropics/claude-tag-wif-gateway-sample`, the reference implementation of the "Connect a gateway" connection in the Claude Tag documentation. The repository is unmaintained sample code that takes no contributions and is not a supported product, so review it against your own security requirements before any production use.

1. Create a virtual environment and install the development requirements.

```bash
python3 -m venv .venv && .venv/bin/pip install -r requirements-dev.txt
```

2. Run the tests. They work fully offline with no Anthropic dependency, because the suite in `tests/` mints its own tokens with locally generated throwaway keys.

```bash
.venv/bin/python -m pytest
```

The suite confirms that a valid token is accepted against a local JWKS (a published set of signing keys), and that the gateway rejects tokens with a wrong audience, a bad signature, an expired lifetime, a wrong issuer, `alg=none`, an unknown key id or missing claims.

3. Copy the example configuration, then edit the copy with your real values.

```bash
cp config.example.yaml config.yaml
```

4. Set `audience` in `config.yaml`. The audience is the gateway's public address: `https://` followed by the host name in lowercase, on the standard port, with no path, query string or trailing slash, for example `https://gateway.example.com`. Every token's `aud` claim will carry exactly this value.

5. Start the server.

```bash
.venv/bin/python -m uvicorn gateway.main:create_app --factory --port 8000
```

The sample can also be built and run with Docker, with `config.yaml` mounted read-only at `/app/config.yaml` and downstream credentials passed through `-e`.